**Moving a repository between write and read-only access in a Claude Tag Bundle**

To switch a GitHub repository in a Claude Tag Bundle from write access to read-only access, or the reverse, the request has to carry both the write-access list and the read-only list. Any list that is omitted stays as it is, while one sent as null or empty is cleared. Entries new to a list are accepted only if they are available to the organization. These rules belong to Update Bundle Repositories in Anthropic's beta Organization API:

```
POST /v1/organizations/claude_tag/bundles/{bundle_id}/repositories
```